The server Deployment of self-hosted Claude Managed Agents runs in the `cma-server` namespace on Kubernetes and has to be stopped before a restore swaps the databases. With `$server` set to that Deployment's name, scale it to zero and wait for its pods to be deleted:

```bash
kubectl -n cma-server scale deployment/$server --replicas=0
kubectl -n cma-server wait --for=delete pod -l anthropic.com/role=server --timeout=90s
```

The second command waits up to 90 seconds for pods labeled `anthropic.com/role=server` to disappear.